The Promptless plugin for Claude includes six tools whose names refer to documentation files and collections. Two have names about listing: `list_doc_collections` and `list_documentation_files`. One is named for reading, `read_documentation_file`, and one for searching, `search_documentation`. The remaining two are named for changing files, `edit_documentation_file` and `write_documentation_file`. All six appear in the tool list on the Promptless page of the Claude marketplace.